**I kicked off a deployment run by hand to test my webhook and received no `deployment_run.started`. Also, how do I pair up start and finish events?**

Manual runs don't emit these events. In Claude Managed Agents (beta), only scheduled runs produce the deployment run webhooks: `deployment_run.started`, `deployment_run.succeeded` and `deployment_run.failed`. To see them, let a run start from the deployment's schedule.

For pairing, use `data.id`, which is the run ID. A `deployment_run.succeeded` or `deployment_run.failed` event carries the same `data.id` as the `deployment_run.started` event of that run, so you can record the ID at the start and match the outcome against it.